A student who wants to work responsibly with AI while studying, planning a career, and aiming for academic success has a dedicated option on Claude Academy. The listed time commitment is 3 hours, with 1 quiz included. This course, which builds AI fluency skills for those purposes, is called AI Fluency for students.